# Design note: choosing how an MCP server lets Claude in

A remote MCP (Model Context Protocol) server gives Claude access to a product, and its developer has to decide how that access is authenticated. This decision belongs at the start of the project, ahead of the tool code.

## Three basic approaches

- **OAuth 2.0.** Every user signs in with an account of their own. Claude's OAuth client differs from the generic MCP specification in a few places, so a team taking this route compares its setup with Claude's client.
- **A static credential.** Claude attaches the credential as a request header to each call it makes to the server.
- **No authentication.** The server lets Claude in without any credential.

Some of the supported authentication types require contacting Anthropic before you can use them. Find out whether your chosen type is one of those while you are still planning.

## Two related flows

**Lazy authentication** fits a server whose tools are mixed, with some that need the user's account and some that don't. The account-free tools are usable immediately. Sign-in is put off until Claude reaches a tool that requires the account.

**Enterprise Managed Auth** fits organization-wide use. A server that supports it enables auto-connect, which lets an organization connect its users with no consent screen.

## Matching needs to options

| Need | Option |
| - | - |
| Each person uses their own account | OAuth 2.0 |
| Some tools should work before sign-in | Lazy authentication |
| An organization connects its users without a consent screen | Enterprise Managed Auth |